Dreams are a Claude Managed Agents feature that became available as a research preview on May 6, 2026. A dream reads an existing memory store alongside past session transcripts and produces a reorganized output memory store. In that output, duplicates are merged, stale entries are replaced, and new insights are surfaced. Dream endpoints are gated by the `dreaming-2026-04-21` beta header, and you must request access to try them.